Mei-Ling is a freelance front-end developer building a help widget for an online bike shop. To get a demo working quickly, she considers putting both of her Zoom credentials into the JavaScript bundle that customers' browsers download.

One of them must not go there. The Zoom plugin's Cobrowse SDK reference (part of `anthropics/knowledge-work-plugins`) states: "Keep `ZOOM_SDK_SECRET` server-side." That variable is the secret used for SDK auth signing with the Zoom Cobrowse SDK, a different job from `ZOOM_SDK_KEY`, which supplies the SDK identity. A browser bundle runs on the client, so placing the secret in it breaks the rule.

Mei-Ling sets `ZOOM_SDK_SECRET` in the `.env` file of the shop's backend, using the value from App Credentials of the Cobrowse/Contact Center SDK app in the Zoom Marketplace, and leaves it out of the widget code.